Questrade is a plugin in the Claude marketplace that links Claude to a user's Questrade brokerage account. Its listing names three things a user can do once the account is connected: check their portfolio, get real-time market data, and explore trades. The listing's own summary reads, "Connect Claude to your Questrade brokerage account to check your portfolio, get real-time market data, and explore trades."